The pause statement for scheduled deployments runs in a different place on each platform when you restore a self-hosted Claude Managed Agents backup from 0.20.0 or later. On Kubernetes, connect to `<database>` as `<role>`:

```sql
UPDATE deployments SET paused = TRUE, next_run_at = NULL
  WHERE archived_at IS NULL AND NOT paused RETURNING id;
```

On Docker Compose, go through the `postgres` container from the old Compose directory:

```bash
docker compose exec -T postgres sh -c 'psql -U "$POSTGRES_USER" -d "$POSTGRES_DB" \
    -c "UPDATE deployments SET paused = TRUE, next_run_at = NULL WHERE archived_at IS NULL AND NOT paused RETURNING id"'
```

Save the returned IDs.